A freelance developer building a library catalogue assistant is tired of describing every function twice, once in TypeScript and again as a long block of JSON listing its parameters. He also wants the arguments Claude sends to be checked. The Claude TypeScript SDK's tool runner, which is in beta, covers both needs. Its recommended helper, `betaZodTool()`, describes each tool with a short schema written in Zod, a TypeScript library for declaring and validating the shape of data. That schema takes the place of the handwritten JSON schema and also validates the input Claude sends to the tool. The helper needs Zod 3.25.0 or later, which a fresh `npm install zod` provides.

```typescript
import { betaZodTool } from "@anthropic-ai/sdk/helpers/beta/zod";
import { z } from "zod";

const bookTool = betaZodTool({
  name: "find_book",
  description: "Find a book in the library catalogue by its title.",
  inputSchema: z.object({
    title: z.string().describe("The title to search for"),
  }),
  run: async ({ title }) => findBook(title),
});
```

Here `findBook` is his own catalogue function.